**I'm porting our Claude fast mode fallback to Microsoft Foundry. I assume I still just drop the `speed` field on a 429?**

That approach doesn't carry over. On Claude in Microsoft Foundry, speed is determined by the deployment, and fast mode requests leave out `speed` to begin with, so there is no field to drop. Fast mode has its own model IDs there, ending in `-fast`.

Falling back means changing the target: catch the rate limit error and resend the request to a deployment of the standard model. With Claude Opus 5.5, for instance, the first attempt goes to a `claude-opus-5-5-fast` deployment and the fallback goes to a `claude-opus-5-5` deployment. Your code needs to know about both deployments.